**Keeping a contracts playbook current: the `review-proposals` skill**

Anthropic's GitHub repository anthropics/claude-for-legal includes the Commercial Counsel plugin, whose identifier is `commercial-legal`. It covers in-house commercial contracts work such as vendor agreement review, NDA triage and renewal tracking. The plugin is built around a team practice profile, a file first written by a cold-start interview in which the plugin asks about the team's playbook positions and escalation rules.

Updates to that playbook can come from the playbook-monitor agent, which surfaces proposals. The `review-proposals` skill is where an attorney deals with them. It lets the attorney go through the pending proposals and approve or reject each one, and it applies the approved changes to the practice profile. The agent proposes, the attorney decides, and the skill carries out the decision.

The profile that receives approved changes is stored at this path:

```
~/.claude/plugins/config/claude-for-legal/commercial-legal/CLAUDE.md
```

The skill's description names the situations it is meant for. One is that the playbook-monitor agent has surfaced proposals. Another is that the user says "review playbook proposals" or "what playbook updates are pending". A third is that the user wants to step through deviation-driven playbook changes. In each of these cases the object of the review is the same: the set of pending proposals and their effect on the `CLAUDE.md` practice profile.